**Q: I'm writing a type for the Claude Tag Create Bundle response. Which fields come back, and which can be null?**

The beta endpoint `POST /v1/organizations/claude_tag/bundles` returns a `BetaClaudeTagBundle` object, which represents a Bundle, a named set of access Claude can use in Slack. It has seven fields:

- `type` is `"bundle"`.
- `id` is the identifier string and starts with `capp_`.
- `created_at` is the date-time when the Bundle was created.
- `updated_at` is the date-time of the last change.
- `display_name` is the name and is always set.
- `description` is a string, or null when the Bundle has none.
- `instructions` is a string, or null when the Bundle has none.

Only the last two need nullable types.